# Briefing: The Validation Checklist for CLAUDE.md Updates

**Where it comes from.** The checklist closes `update-guidelines.md`, a reference file of the claude-md-improver skill. That skill belongs to the CLAUDE.md Management plugin (`claude-md-management`) in Anthropic's claude-plugins-official GitHub repository. Besides validation, the file explains what belongs in a CLAUDE.md project memory file, what does not, and the format for proposing changes.

**What it asks.** Claude verifies six items before finalizing an update:

- [ ] Each addition is project-specific
- [ ] No generic advice or obvious info
- [ ] Commands are tested and work
- [ ] File paths are accurate
- [ ] Would a new Claude session find this helpful?
- [ ] Is this the most concise way to express the info?

**What fails the first two items.** A sentence saying that a `UserService` class handles user operations is obvious information, since the name of the class already conveys it. Instructions to always write tests for new features or to use meaningful variable names are generic: they apply universally and say nothing about the project at hand. The guidelines reject both kinds.

**What the guidelines want instead.** Gotchas and non-obvious patterns are among the recommended additions, because recording them stops a later session from going through the same debugging again. The illustrative entries read:

```markdown
## Gotchas

- Tests must run sequentially (`--runInBand`) due to shared DB state
- `yarn.lock` is authoritative; delete `node_modules` if deps mismatch
```